**Does an uploaded file pass through Anthropic?**

*I'm new to this and trying to picture the data flow. If Claude attaches a file to a web form using the browser use tool, does the file go to Anthropic first?*

Uploaded files stay in your environment. So do downloaded files and the browser session itself, because your application executes every `browser_toolset_20260801` call against its own browser automation and nothing runs on Anthropic's side.

What does travel is whatever you send back as tool results. Screenshots, page text, and tab state become part of your API request content. If the form shows a preview of the file and you return a screenshot of it, that screenshot is in the request. Returned content follows the standard retention policy, or your zero data retention (ZDR) arrangement if you have one.